**Setting the bar before checking Claude model prices**

A low price is worth nothing if the model cannot do the job well enough to ship. For that reason, a team comparing Claude models first decides what percentage of its test cases (inputs with expected answers) a model must answer correctly, and settles that number before any pricing is consulted. Like a buyer measuring a wall before shopping for ladders, the team learns the height to reach first. This minimum share of correct cases is known as the accuracy floor.